**Why one sentence triggered two kinds of work**

A QA engineer named Leila types "Create Meeting and tell me when a participant arrives" into a test harness and sees both API calls and event handling selected. She wants to know which words caused it.

The harness uses `chooseRestWebhookChain`, the skill-selection function from the partner-built Zoom plugin's REST + webhooks chaining guide. It lowercases the query, so capitalization makes no difference, and then tests two regular expressions:

```ts
const q = query.toLowerCase();
const needsRest = /create meeting|update meeting|list users|rest api|\/v2\//.test(q);
const needsWebhook = /webhook|event|meeting\.started|participant|real-time update/.test(q);
```

REST is needed when the text contains `create meeting`, `update meeting`, `list users`, `rest api` or `/v2/`. Webhooks are needed when it contains `webhook`, `event`, `meeting.started`, `participant` or `real-time update`. Leila's sentence matched `create meeting` in the first pattern and `participant` in the second, so both flags came out true.